When a user explicitly asks for fresh content, or when a page changes rapidly, the web fetch tool in the Claude Messages API can skip cached content and retrieve the page afresh. The switch for this is `use_cache`, an optional boolean set to `false` in the tool definition. Outside those two situations it should not be turned off. The field exists on the `web_fetch_20260309` and `web_fetch_20260318` types.

```json
{
  "type": "web_fetch_20260318",
  "name": "web_fetch",
  "use_cache": false
}
```